Priya was planning a database migration with Claude Code. She kept a scratch file listing which steps had to finish before others could start: back up first, then alter the schema, then backfill the rows.

Claude Code 2.1.16 (January 22, 2026) added a new task management system, and its new capabilities included dependency tracking, the ordering that her scratch file recorded by hand.

Her teammate wanted to stay on the old system a little longer. Claude Code 2.1.19 (January 23, 2026) added the `CLAUDE_CODE_ENABLE_TASKS` environment variable for that case. Setting it to `false` kept the old system:

```bash
CLAUDE_CODE_ENABLE_TASKS=false claude
```

The variable was introduced as a way to keep the old system temporarily. Running `claude --version` shows which release is installed.